**Sources to check alongside Claude Tag's network events export**

The network events export, the hourly JSON file on Claude Tag's Activity page, is best effort and can miss requests, so it can't settle alone whether Claude made a request to a connected service. Check that service's audit log as well as the export. On the Enterprise plan with the Compliance API enabled, also check the session's transcript, which includes Claude's tool calls and their results.